The quality rubric of the dcf-model skill in Anthropic's anthropics/financial-services repository gives six criteria that every discounted cash flow (DCF) model must maximize:

1. Realistic revenue and margin assumptions based on historical performance
2. Appropriate cost of capital calculation with proper CAPM (capital asset pricing model) methodology
3. Comprehensive sensitivity analysis showing valuation ranges
4. Clear terminal value calculation with supporting rationale
5. Professional model structure enabling scenario analysis
6. Transparent documentation of all key assumptions